**The workspace trust dialog and subagent frontmatter hooks in Claude Code**

The workspace trust dialog in Claude Code controls whether a project-level subagent's frontmatter hooks run. Accept it for the folder that contains the agent file, and the hooks defined in that file's frontmatter are allowed to run. Two kinds of subagent don't need this step: user-level subagents stored in `~/.claude/agents/`, and definitions passed with the `--agents` flag.